`build-zoom-rest-api-app` is a reference skill for the Zoom REST API, stored at `skills/rest-api/SKILL.md` in the partner-built Zoom plugin of the anthropics/knowledge-work-plugins GitHub repository. Its documentation library is divided into four categories: core concepts, complete examples, troubleshooting and references. These correspond to the folders `concepts/`, `examples/`, `troubleshooting/` and `references/`, and the skill file links to each guide with a short description of what it covers.